**Starting from nothing for a subtitle converter**

A video startup's agent runs a conversion script, opens subtitle files and saves the results. The developer has been switching off unwanted abilities one by one, and the list of exclusions is longer than the list of what the job needs.

Claude Managed Agents (beta) allows the reverse approach. The `default_config` object of `agent_toolset_20260401`, the built-in toolset, sets the baseline for every tool, and individual `configs` entries override that baseline. Set the baseline to off, then enable the few tools required:

```json
{
  "type": "agent_toolset_20260401",
  "default_config": { "enabled": false },
  "configs": [
    { "name": "bash", "enabled": true },
    { "name": "read", "enabled": true },
    { "name": "write", "enabled": true }
  ]
}
```

The converter ends up with shell access, file reading and file writing. The remaining five tools stay disabled.